**Running orchestrate_reprice.py**

`orchestrate_reprice.py` is the orchestrator script of the tres-asc845-swap-reprice-skill in the TRES Finance plugin for Claude Code. It handles MCP response shapes, the account filter, the preview and the mutation JSON, and it runs from the skill's `scripts/` directory:

```bash
cd "${CLAUDE_PLUGIN_ROOT}/skills/tres-asc845-swap-reprice-skill/scripts" && \
python3 orchestrate_reprice.py \
  --input /path/to/swap_reprice_input.json \
  --account-name "Swaps Clearing Account" \
  --output /path/to/reprice_plan.json \
  --mutations-output /path/to/reprice_mutations.json
```

To filter by ERP account number, `--account-value` takes the place of `--account-name`. When the user requested activity filters, they are passed as, for example, `--activity-tags SWAP "STAKING LOCKUP"`.